**What goes inside one entry of the egress allowlist? I'd like a wildcard for our internal domain, only for Code.**

Each `allowedEgressHosts` entry in Claude Desktop on 3P (third-party deployments) has one required and two optional attributes:

```json
{"host": "*.corp.com", "surfaces": ["code"]}
```

`host` is required. It takes a host, a wildcard, `$packageManagers`, or `*` for all. A wildcard such as `*.corp.com` matches subdomains only. A host or wildcard can end in `:port`, but Code ignores the port.

`surfaces` picks the part of the app, `claude` or `code`, and covers both when left out. `tools` accepts `WebFetch`, which opens the host to web fetch alone. If you omit `tools`, commands can reach the host too.